**A Claude API command line for Windows, Linux and macOS**

Developers on Windows, on Linux or on a Mac can all call the Claude API from a terminal with Anthropic's official Claude Platform CLI. Those three operating systems are the tool's stated requirement. From any of them you can upload files, send messages, manage agents and sessions, and script API calls. The tool is named `ant`, and it lives in the `anthropics/anthropic-cli` repository.